**What do I give up by swapping an org-wide wildcard in a Claude Tag Bundle for named repos? I need to drop one repository that it covers.**

Swapping is the right method. An `owner/*` entry such as `acme-labs/*` covers every repository that Claude's GitHub App reaches in that GitHub organization, so removing one means replacing the entry with the repositories to keep.

Two consequences follow. The replacement counts as adding those repositories, which organizations with restricted changes can't do; that group includes organizations that store data outside the US. The list also stops covering repositories that the GitHub App reaches later. You make the swap with an update in the Claude Tag API (beta, Claude Enterprise organizations only), which replaces the whole list you send.